**Chartography is public, so I was planning to fine-tune on it and republish the charts. That's fine under its license, isn't it?**

No, neither plan is covered that simply. Chartography, the Surge AI benchmark of 100 chart-reading questions used to evaluate the Claude Cookbook zoom tool on `claude-fable-5` and `claude-sonnet-5`, is a held-out evaluation set, so don't use it for training. Its dataset card ships a canary string, a marker included for exactly that purpose. Licensing is also split. The prompts, golden answers and metadata are © Surge AI under CC BY 4.0, while chart images sourced from the web remain the property of their original rights holders. The cookbook redistributes nothing from the dataset and generates its own demonstration chart.